**Why a forward in `~/.ssh/config` doesn't take effect on a Claude Desktop session connection**

A user may write forwarding or commands into a host's entry and find that the connection carrying the Claude Desktop SSH session ignores them. Switching between the OpenSSH client and the built-in client makes no difference. The settings left off are the commands `RemoteCommand` and `LocalCommand`, plus six forwarding settings: `LocalForward`, `RemoteForward`, `DynamicForward`, `Tunnel`, `ForwardX11` and `ForwardAgent`. Before version 4.16336.0, the terminal's own `ssh` still applies forwarding and `LocalCommand`.